Last year a yoga studio owner forgot to cancel a software plan and paid for twelve more months. A new agreement is on her desk, and she wants to avoid a repeat.

The SaaS example for the contract-review skill in Anthropic's Small Business plugin marks this risk as a red flag, to push back on before signing. Its clause renews the agreement for successive one-year terms unless a party gives written non-renewal notice "no less than sixty (60) days prior to the end of the then-current term." Missing that window commits the customer to another year, and the example notes that a USD 2,400/year contract is easy to overlook.

The example offers three responses: ask to reduce the opt-out to 30 days, ask the vendor to take on a reminder obligation, or, alternatively, put the opt-out deadline on the calendar right away.